**Person or pipeline? The dividing line in Access Transparency**

A prompt sent to the Claude Messages API can be handled at Anthropic by software or viewed by a person. Access Transparency, offered to eligible customers and delivered through the Compliance API, treats the two differently. An organization that wants evidence of whether Anthropic employees viewed its prompts and responses should know which side each case falls on.

**A person.** An Anthropic reviewer opens covered content in an internal tool. The tooling that can reach such content is instrumented to emit an event on every view, so an `anthropic_access` activity is written to the organization's Activity Feed.

**A pipeline.** Model serving handles the request, and safety classifiers and abuse-detection pipelines process the content as part of normal operation. Anthropic's automated safety systems do their work in a secured pipeline without interactive human access. No `anthropic_access` event results from any of this.

**A pipeline that preserves content.** Here automation does leave a mark. When automated processing initiates preservation, Access Transparency records a `cmek_preserve` event (CMEK is short for customer-managed encryption key). No other event can be initiated by automated processing.

Consider a week in which a covered workspace sends steady traffic and the feed shows zero `anthropic_access` activities. The content was still served, and automated systems still processed it in the ordinary way. The count of zero concerns only recorded human views of covered content.

To learn whether your organization is eligible, read your contract terms or contact your Anthropic account representative.